**`git clone --local` fails in a Cowork folder**

If `git clone --local` fails inside a folder connected to a Cowork session, drop `--local` and clone again. Two other commands fail in the same place: `cp -l`, and `ln` when it is run without `-s`. For those, make a copy of the file. All three failures share one cause, which is that a connected folder doesn't allow you to make hard links.